Two requests can arrive at the Claude API with identical content, one sent by a developer and the other by a service account (an organization's named, non-human identity). The API tells these callers apart by looking at the credential attached to each request. Every request to the Claude API must carry one, so choosing a credential is part of setting up any code that calls Claude.